A game studio runs agent jobs on its own build machines. The worker's role can read the environment through `GetEnvironment`, yet it is refused whenever it asks for the next job or reports that it is still alive.

The missing permission on Claude Platform on AWS is the IAM action `aws-external-anthropic:ProcessEnvironmentWork`. It lets a self-hosted sandbox worker poll for environment work items, acknowledge them, send heartbeats, stop them and post results. These routes depend on it:

```text
GET  /v1/environments/{id}/work/poll
POST /v1/environments/{id}/work/{work_id}
POST /v1/environments/{id}/work/{work_id}/ack
POST /v1/environments/{id}/work/{work_id}/heartbeat
POST /v1/environments/{id}/work/{work_id}/stop
```

The poll route explains the confusion: although it uses `GET`, it sits outside `GetEnvironment`. Allowing `ProcessEnvironmentWork` on the worker's role authorizes all five routes.